**We want to pilot Claude in a single Slack channel before rolling it out. How do I keep it from answering elsewhere?**

Turn Claude Tag off everywhere, then back on where you want it:

1. Go to **Claude's access > Channels > Slack** and turn off **Respond in all channels** at the top of the **General** tab.
2. Open each workspace or channel page that has its own setting and click **Use inherited setting**.
3. Open the pilot channel's page from the **Channels** tab and turn on **Enable Claude Tag in this channel** at the top of its **General** tab.

One-to-one DMs, guest channels, and shared channels need more than these switches. The method is also unavailable if the **Slack** page shows **Respond in channels** instead of **Respond in all channels**.